A developer at a bicycle-rental startup is reading what her route-planning agent said during a run. The conversation alone doesn't answer her questions about spending, failing tools or the files that the agent had available, and she is about to query for each separately.

In the Console session viewer for Claude Managed Agents, these details sit in the Inspector, a side panel that the `d` key toggles. The viewer is under **Managed Agents**, then **Sessions**, in the Console sidebar, for Developers and Admins only. The Inspector has five tabs:

- **Session**: details, metadata and cumulative cost against the budget.
- **Events**: raw events in server order.
- **Tools**: each configured tool with call counts and failures.
- **Resources**: mounted files, repos, memory stores, outputs and skills.
- **Threads**: status, context size and cost per thread.

She opens the session, presses `d` and picks a tab for each question.